# Self-test: edge cases in offering zero data retention on Claude Platform

Each exercise concerns a company that offers zero data retention (ZDR) to its customers ("end customers"), who must meet Anthropic's eligibility criteria on certain models.

**1. Two organizations on the Claude API and one on Microsoft Foundry are linked in the Verification Portal. How many acceptances of the Platform Zero Data Retention terms are needed, and who accepts?**
One, made in an organization on the Claude API. The person who accepts must be an admin of both Claude API organizations. Organizations on Microsoft Foundry, Claude Platform on AWS, and Claude Models on Google Cloud (Anthropic managed) are exempt from that admin requirement.

**2. Are the company's own employees its end users?**
No. The term means people outside the company who use its product or service. If those people can't direct or prompt the model, the company classifies each offering in its product.

**3. The company believes all of its offerings are non-promptable. Can it skip the terms?**
Only after its account team confirms that it has nothing but non-promptable offerings. It should also ask that team how the eligibility check applies, how to separate traffic, and how many user profiles it needs.

**4. How does the company learn that Anthropic's eligibility list has changed?**
It repeats the first request of the list's API download and compares the ID with the one it holds. A different ID calls for downloading the new file and using it for end customers not yet marked as eligible on their user profiles.

**5. The new file omits a customer who was eligible when first served with ZDR. Are they still eligible?**
Yes, unless Anthropic says otherwise. For Claude Opus 5.6, eligibility must hold when the customer is first served with ZDR on or after February 1, 2027.